**Q: My understanding is that the LinkSquares plugin for Claude is basically a contract search box, and anything beyond looking things up means switching to another application. Is that right?**

No, search is only one part of it. The LinkSquares listing on the Claude marketplace says that the plugin brings contract lifecycle management and contract intelligence into Claude. It names four things that users can do there: create agreements, manage legal requests, search their contract repository, and take action on legal work. The listing states that all of these can be done "without switching applications." The tool list reflects that wider scope, since it includes `create_agreement`, `legal_request_action` and `update_form_field` alongside the search tools.